`max_tokens` on an on-demand compaction request (Claude API beta `compact-2026-09-04`) sets the room available for writing the summary. Set it to 16,000 or more. Streamed requests at high effort levels call for larger values: 64,000 at `xhigh` effort, and the model's output limit at `max` effort. A summary that gets cut off yields no `compaction` block.